**Does a typo in the workspace ID give the same error as leaving it blank? Using Python's `AnthropicAWS`.**

No, the two mistakes surface at different moments on Claude Platform on AWS. The workspace ID, given as `workspace_id` or through `ANTHROPIC_AWS_WORKSPACE_ID`, routes requests to your Claude workspace.

When it is missing, `AnthropicAWS()` throws while the client is being constructed. Nothing is sent, so there is no HTTP status to read.

When it is present but wrong, think of it on seeing a 403. That status means the request reached the server, and a wrong `workspace_id` is one cause to check. It is not the only one: a missing IAM action on the calling principal can also produce the 403, so check both.